**Shaping a batch review with plain instructions**

A procurement platform reviews vendor contracts in bulk. Its developer wants findings double-checked, unreadable files reported, and the job bounded in time.

With dynamic workflows in Claude Managed Agents (beta, `multiagent_20261001` type, unavailable on Amazon Bedrock), the agent writes the program that a background workflow run executes. Prompt instructions can guide how that run works:

- **Splitting:** "In a run, use one agent per contract. Then have a second agent review every contract, not only the ones where the first agent found something, and look for what the first agent missed. Anything that fails the review gets redone and reviewed again."
- **Failures:** "One agent failing must not fail the run. If an agent fails to read a contract, list that contract as not covered. When the run ends, tell me which contracts weren't covered."
- **Time:** "Give the run a one-hour time limit."